A pub-quiz host who writes C# wants a command that asks Claude one question and prints the answer, so she can check her question sheet before Thursday night.

The call is `client.Messages.Create` in the Anthropic C# SDK, awaited with a `MessageCreateParams` object from `Anthropic.Models.Messages`. She sets `Model`, `MaxTokens` and `Messages`, writing her question as a `UserMessageParam`:

```csharp
using Anthropic;
using Anthropic.Models.Messages;

AnthropicClient client = new();

var parameters = new MessageCreateParams
{
    Model = "claude-opus-5-6",
    MaxTokens = 16000,
    Messages = [new UserMessageParam { Content = "Which planet has the shortest day?" }]
};
var response = await client.Messages.Create(parameters);

foreach (var text in response.Content.Select(b => b.Value).OfType<TextBlock>())
{
    Console.WriteLine(text.Text);
}
```

The reply is a list of `ContentBlock` union wrappers rather than a string. `.Value` unwraps each one, and `.OfType<TextBlock>()` keeps only the text blocks. The code assumes `ImplicitUsings`, which `dotnet new console` turns on.